Comparing two variants of a Claude app only works if each call ran on the requested model. In the `/claude-api build-eval` workflow, an alias resolving to its documented snapshot is acceptable, and any other difference in the response's `model` value should fail the attempt loudly. That value, never the config setting, goes on the results row. The check has a blind spot, since responses may not reveal a fallback, so provider usage or billing records, where available, serve as a second test. Both measures target silent model substitution such as capacity reroutes.